**Q: Which plugin-structure example includes an MCP server, and what else is in it?**

That is advanced-plugin.md, which the plugin-structure skill's README labels an "Enterprise-grade plugin." The skill belongs to the plugin-dev toolkit for building Claude Code plugins, in the GitHub repository anthropics/claude-plugins-official. MCP stands for Model Context Protocol, and MCP server integration is one of six things that this example demonstrates. The remaining five are multi-level organization, shared libraries, configuration management, security automation and monitoring integration. It is a complete plugin example, one of three in the skill, with minimal-plugin.md and standard-plugin.md being the other two.